Anyone checking the terms under which they may use the Swift code that connects Claude to Apple's `LanguageModelSession` API is looking at the Apache 2.0 license. The code published under that license is Claude for Foundation Models, Anthropic's package for Apple's Foundation Models framework. It is in beta, and its APIs might change during the beta.